Getting a summary of a Python file from Claude can take a single instruction such as "Open the ./main.py file and summarize its contents". The Claude Academy course "Building with the Claude API" traces three steps that follow: Claude requests a view of main.py, reads what comes back, and writes the summary. The first step runs through the text editor tool, the built-in Claude API tool for files and directories whose operations the developer's application performs.